**Q: I'm new to connectors. Is it right that one can show its own interface inside the Claude chat, so I don't have to open another tab?**

That's right, and the feature is called MCP Apps. It lets Model Context Protocol (MCP) servers render interactive UI directly in a Claude conversation. A user can see what a connector is doing and work with it inline, without switching tabs. Anthropic listed MCP Apps in its July 28, 2026 announcement among the things it had shipped for MCP in Claude that year. In the MCP 2026-07-28 spec, MCP Apps ship under the versioned extensions framework, together with Tasks.